Airtree's Head of Marketing and Comms used Claude Cowork to convert a dense media briefing document into an interactive quiz app, according to Jackie Vullinghs, Partner at the venture capital firm. The app was for spokesperson interview preparation. It pulled out key messages, insights and data points and prompted the spokesperson to think through responses rather than passively read a brief.